Most model IDs that support schema-following JSON on Claude Platform look like `claude-opus-5-6` or `claude-sonnet-4-6`, with no date at the end. Two are written differently. The 4-5 Haiku model is listed with the suffix `20251001`, and the 4-5 Opus model with `20251101`. In full, the dated IDs supported by structured outputs, the feature that makes Claude's reply match a supplied JSON schema, are `claude-haiku-4-5-20251001` and `claude-opus-4-5-20251101`.